**Q: Checking my understanding of the claude-code-setup plugin's hook advice: blocking rules go on PreToolUse, and formatters and tests go on PostToolUse. Correct?**

Yes. The `hooks-patterns.md` reference of the plugin's claude-automation-recommender skill divides its recommended Claude Code hooks, commands that run automatically in response to Claude Code events, across three event types.

PostToolUse hooks handle auto-formatting, linting, type checking and running tests after edits. PreToolUse hooks block edits to sensitive files, such as `.env` or `credentials.json`, and to lock files, such as `package-lock.json`. The third type is the Notification hook, which the reference uses for alerts, for example a sound when Claude requests permissions or a notification when it is waiting for input.